# Which Claude Managed Agents notebook should you open?

Claude Managed Agents is Anthropic's hosted runtime for agents, and the Claude Cookbooks include a set of notebooks about it. These four goals each point to one of them.

**You are new to the API.** Start with `CMA_iterate_fix_failing_tests.ipynb`. It belongs to the guided tutorials, which cover the Managed Agents API surface end to end by way of realistic workflows. The tutorials have no strict reading order, but this one introduces every API shape on which the rest are built.

**Your agent needs a real database.** Choose `CMA_with_mongodb_atlas.ipynb`, the consolidated cookbook for using MongoDB for retrieval, graph traversal and as the agent's system of record. It lays out three ways of connecting MongoDB to the agent and shows where the credential lives in each. It presents vector, full-text, hybrid and graph retrieval as liftable building blocks. It also builds a complete fraud-review agent with a human in the loop, in which MongoDB Atlas is the system of record and the audit backbone.

**You want a report from a dataset.** Use `data_analyst_agent.ipynb`. Its analyst agent works with pandas and plotly to turn a CSV into a narrative HTML report. You configure the environment and agent, mount the dataset, stream the run and collect the generated artifacts.

**You need to review what agents have already done.** Go to `CMA_agent_security_review.ipynb`, a review system for finished sessions. You describe each agent's limits and convert logs from Managed Agents, the Messages API or the Agent SDK into transcripts. Claude reviews each session in a dynamic workflow, and the result is a ranked report with quoted evidence.